Moving an application to another cloud won't necessarily clear a 400 error caused by two beta headers on a Claude Managed Agents memory store call. Memory stores (beta) hold what an agent carries from session to session, and a store call sending `agent-memory-2026-07-22` and `managed-agents-2026-04-01` together is refused on the Claude API. The identical refusal occurs on Claude Platform on AWS and on Claude Models on Google Cloud (Anthropic managed). All three expect `agent-memory-2026-07-22` without the other value on these calls.